Imagine an upgrade checklist for the Claude API's Python SDK that describes a 0.x to 1.x change one way, while the SDK maintainers' change list describes it another way. The checklist yields. The developer applies what the maintainers' list says and records that the two differed. That authoritative list lives in the repository of the `anthropic` Python SDK under the name `MIGRATION.md`.